Architecture design, legacy analysis, complex code generation and multi-step workflow execution made up the core work when LG CNS, the IT services arm of LG Group, modernized legacy enterprise systems with Claude Code. For all four of these tasks, the engineers in the company's Build Center depended on one model, Claude Opus 4.6.